Devi runs a payments team that has written its shift handoffs the same way for years, and she worries that adding Claude to the channel will force a new layout on everyone. It will not. The `oncall-handoff` skill in Anthropic's claude-tag-oncall plugin (GitHub repository anthropics/claude-tag-plugins) ships a default skeleton in `references/template.md`. With it, Claude copies the headings, follows the one-line guidance under each, and then deletes the guidance along with any section that would be empty. That skeleton is a fallback. Where the team's playbook, runbook, imported custom-instructions doc, oncall memory (the shared notes that every channel reuses), or a person in the channel defines a different template, Claude uses the team's version. Devi's existing format wins as long as it is defined in one of those places.